The tunnel edge is the destination of the only firewall allowance that cloudflared needs in Claude Platform's MCP tunnels (research preview). It consists of Cloudflare edge servers in the IPv4 range `198.41.192.0/19` and the IPv6 range `2606:4700:a0::/44`, reached on port 7844 over TCP and UDP. cloudflared, the tunnel connector running in your network, dials these servers itself. The rule is therefore an egress rule, and the tunnel opens no inbound port.